**Proxy, deployment and WSL keys that a Claude Desktop bootstrap response can't set**

`egressProxyUrl` and `egressProxyPacUrl` configure Claude Desktop's network proxy, and the app reads them only from device management or the local configuration file. A bootstrap server, the endpoint that returns each user's configuration, can't supply them, because the app may need the proxy to reach that endpoint at all. `deploymentMode` is likewise read from the device only. `disableWslSessions` is read from an MDM (mobile device management) profile only. The app ignores all four in a bootstrap response.